**Q: We've shipped plenty of APIs but this is our first MCP server with tools. Which security measures are mandatory rather than nice to have?**

The security considerations for tools in the Model Context Protocol (MCP) specification, version 2026-07-28, place four MUST-level requirements on servers:

- Validate all tool inputs.
- Implement proper access controls.
- Rate limit tool invocations.
- Sanitize tool outputs.

Together they address the arguments coming in, who may do what, how often tools get called, and the data going back out. These duties sit with the server. The specification gives clients a separate list of SHOULD-level measures, including confirmation prompts for sensitive operations and timeouts for tool calls, and your server's four obligations apply in addition to those.